**Using `startup()` on application boot**

`startup()` from the TypeScript Agent SDK is meant to be called early, for example when the application boots. It spawns and initializes the Claude Code subprocess and returns a `WarmQuery` handle. Once a prompt is ready, call `.query()` on that handle and iterate the messages. This ordering moves subprocess spawn and initialization out of the critical path.

```typescript
import { startup } from "@anthropic-ai/claude-agent-sdk";

// Pay startup cost upfront
const warm = await startup({ options: { maxTurns: 3 } });

// Later, when a prompt is ready, this is immediate
for await (const message of warm.query("What files are here?")) {
  console.log(message);
}
```